**Q: I'm new to this. When the Python SDK shrinks my Claude agent's history, can I influence what the summary covers, or is the wording fixed?**

You can supply your own instructions. The `compaction_control` parameter of the Anthropic Python SDK tool runner (`client.beta.messages.tool_runner`, SDK 0.74.1 or later) accepts an optional `summary_prompt` field, a custom prompt for generating the summaries, as described in the Claude Cookbook tutorial of November 24, 2025.

```python
compaction_control={
    "enabled": True,
    "summary_prompt": "Summarize each finished ticket's category and priority, then list the remaining steps.",
}
```

When the token threshold is exceeded, a summary prompt is injected as a user turn, the history is cleared, and the task resumes with only the summary. For Opus 4.6, server-side compaction is recommended instead.